**I'm writing a thin HTTP wrapper for the environment archive call in the Claude API. Which request headers should my wrapper let callers set?**

Three headers are listed for the beta Archive Environment endpoint (`POST /v1/environments/{environment_id}/archive`), and each one is marked optional. `anthropic-version` takes a string. `anthropic-beta` takes an array of AnthropicBeta values. `anthropic-workspace-id` takes a string.

In practice, every documented curl request sets the first two, using `anthropic-version: 2026-10-21` and `anthropic-beta: managed-agents-2026-04-01`. The workspace header shows up in the Claude Platform on AWS request, where it carries the workspace ID. Credentials go alongside these three, such as an `Authorization: Bearer` header holding your API key on api.anthropic.com, so your wrapper should handle authentication as well.